bulk-edit-prices is a skill in the Claude marketplace plugin Bulk Edit Listings for Etsy. It changes prices on many Etsy listings at once in one of two ways: by a percentage, or to one fixed price. The change comes with a before and after table and an approval step. Its intended use is when a seller wants to raise, lower or set prices for several listings.